**After the final result: nothing more**

The final result is the last `tool_result` that an async tool call on the Claude Messages API receives. Up to that point, the call has been answered with `status: "running"`, possibly with progress updates. Once the final result has gone out, your application stops sending blocks with that call's `tool_use_id`. Should the job produce further output afterwards, discard it instead of forwarding it to Claude as another late result for the call.